The launcher script for a bike-share rebalancing agent fails with an empty variable. Its author attached the location of the day's trip log when creating the job, then tried to read that location from the JSON handed to the script.

In Claude Managed Agents, which is in beta, a self-hosted setup claims sessions from a work queue. With `ant beta:worker poll --on-work`, the `ant` CLI passes each claimed work item to the developer's script as JSON on standard input. That work item supplies the session ID. It doesn't include the session's `metadata`, the field where the trip log's path was stored.

One extra request closes the gap:

```
GET /v1/sessions/{session_id}
```

This endpoint retrieves the session, and the script reads `metadata` from it. With the S3 path in hand, the spawn script or `--on-work` handler stages the trip log into the working directory before any tool runs.